**Enforcing a model allowlist across an organization in Claude Code**

Developers can pick a Claude Code model with `/model`, with `--model`, or through the `model` key in their own settings files. An administrator who wants a single allowlist to govern all three places it in managed settings, the settings the organization deploys, under the key `availableModels`. User, project and local files accept that key as well, but managed deployment is what enforces it for an organization.

```json
{
  "availableModels": ["sonnet", "haiku"]
}
```

The Default option needs separate attention, since default prefix matching lets it resolve outside the list unless `enforceAvailableModels` restricts it.